Three hours into refactoring a logistics app with Claude Code, Priya notices that details from the start of the conversation seem to have faded. She has had Claude read many large files along the way and wonders where the room went.

The limit she has reached is the context window: the total amount of text the model can hold in mind at once. Her prompts count toward it, as do Claude's replies and every file it has read. Once the window fills, older content is compacted or dropped.

Running `/context` in Claude Code gives Priya a visualization of what is loaded right now and where the space is being spent. She then manages the window with one of two commands: `/compact` summarizes the conversation so far, and `/clear` wipes the history for a fresh start.